**Q: I'm new to the Claude API and there are several models. What should I think about before picking one?**

Weigh three things. The first is capabilities: list the features and abilities that your application needs from the model. The second is speed, meaning how quickly the model has to respond inside your application. The third is cost, and it has two parts: your budget for development and your budget for production usage. Choosing a Claude model is a balance among these three criteria, so write down your answer to each one before you compare candidates such as Claude Haiku 5.5, Claude Sonnet 5.6, Claude Opus 5.6 and Claude Fable 5.2.